Microsoft Clarity is a plugin listed in the Claude marketplace, where its short description reads "MCP Server for Microsoft Clarity". According to the listing, the extension enables integration between AI systems and the Microsoft Clarity service. The listing names three kinds of material that the integration gives access to: project analytics, documentation and session recordings. The marketplace page carries an "Add to Claude" link.